The fine-grained mouse actions `left_mouse_down` and `left_mouse_up` are what Claude's computer use tool offers for picking out individual cells in a spreadsheet. Use them along with modifier-key combinations when Claude operates spreadsheet software on a desktop. They don't guarantee success on the first try: complex spreadsheet operations might still require multiple attempts, which is a known limitation of computer use.